The Custom tier covers Message Batches API limits on the Claude API that go beyond the Scale tier, which allows 4,000 requests per minute and 500,000 batch requests in the processing queue. To ask for more, contact sales through the Rate limits page in the Claude Console. On Claude Models on Google Cloud (Anthropic managed) and on Claude Platform on AWS, use **Request higher limits** on that page if the option appears.